Roots, in the Model Context Protocol (MCP), are a way to grant an MCP server access to specific files and folders on the user's local machine. They work like a permission system that tells the server which files it may reach. Permission is only part of their job: roots also give Claude the context it needs to find files, because they identify the directories where Claude can look. The MCP SDK does not enforce root restrictions automatically, so the server developer implements that check.